For work with the Zoom Contact Center SDK on Android, the primary reference address given in the Zoom plugin for Claude is https://marketplacefront.zoom.us/sdk/contact/android/index.html. That link heads a short index of the SDK's type names, listeners, enums, methods and deprecation advice. The index is titled Android Reference Map, and it ships inside the contact-center skill of the Zoom plugin, which sits under `partner-built` in the anthropics/knowledge-work-plugins repository on GitHub.